**Building an Amazon Bedrock client for a specific AWS region in Rust**

Targeting `us-east-1` for Claude requests on Amazon Bedrock takes one Cargo feature and one builder chain in the Claude API Rust SDK. Before writing it, confirm that the model is not limited to `bedrock-runtime`; Claude Opus 5.6 is, and such models use the `bedrock` module. Otherwise, enable the feature and build the client with a region:

```bash
cargo add anthropic --features bedrock
```

```rust
let client = anthropic::platforms::bedrock_mantle::ClientBuilder::from_env().region("us-east-1").build()?;
```

The result is the Bedrock Mantle client, from `anthropic::platforms::bedrock_mantle`.